**Two backend teams here, one on Go and one on Java. Which types do we need for Claude's message thread helper?**

Both SDKs use typed params. Go has one struct for creating the thread and another for each turn, and `Send` takes a context:

```go
client.Beta.Messages.NewThread(anthropic.BetaMessageThreadCreateParams{...})
thread.Send(ctx, anthropic.BetaMessageThreadSendParams{...})
```

Java builds `ThreadCreateParams` with a builder, and `send` accepts a string:

```java
client.beta().messages().thread(ThreadCreateParams.builder()...build())
thread.send("...")
```

The `...` stands for your own values. Message threads are a beta feature of the Messages API, and the helper adds the `message-threads-2026-08-12` header for you. It is available from `github.com/anthropics/anthropic-sdk-go/v2` v2.2.0 and from Java SDK 3.2.0. Behavior is the same in both languages.